All afternoon, a developer at a beekeeping-supply shop has tested a customer-questions agent from one terminal, with a server address and credentials exported there for his API client. The disk filled up, he has deleted a session volume, and he plans to restart everything from the same window.

That terminal needs cleaning first. With self-hosted Claude Managed Agents on Docker Compose, Compose passes the values of three variables to the server if they're set, and the server then uses them for its own model calls. Before restarting the stack after a full disk, clear them in the terminal where the Compose commands run:

```bash
unset ANTHROPIC_BASE_URL ANTHROPIC_API_KEY ANTHROPIC_AUTH_TOKEN
```

Only then does he go to the Compose directory, run `docker compose restart postgres`, and follow it with `docker compose up -d`.